A platform engineer hears from the search team that their area's throughput caps no longer suit their launch plans. She needs to see which caps apply to that team and then change one of them.

Workspace rate limits are handled in the Anthropic Python SDK by the beta resource `client.beta.organization.workspaces.rate_limits`, which has one method for reading and one for changing.

```python
limits = client.beta.organization.workspaces.rate_limits
limits.list(workspace_id)
limits.update(rate_limit_id, workspace_id=workspace_id, **params)  # params: request fields
```

`list(workspace_id, **params)` sends GET /v1/organizations/workspaces/{workspace_id}/rate_limits and returns `SyncPageCursor[BetaWorkspaceRateLimit]`. `update` targets a single limit: it sends POST /v1/organizations/workspaces/{workspace_id}/rate_limits/{rate_limit_id} and returns a `BetaWorkspaceRateLimit`. The argument style differs between the two. The workspace ID is positional in `list`, while in `update` the rate limit ID comes first and `workspace_id` is keyword-only.